A flat report of a Claude organization's limits, one line per limiter, takes two nested loops in Python. The outer loop walks the entries and pulls more pages as needed. The inner loop reads each limit's `type` and `value`. An entry also has `models`, which may be empty and isn't used here.

```python
client = anthropic.Anthropic()

rate_limits = client.organization.rate_limits.list()

for entry in rate_limits:
    for limit in entry.limits:
        print(entry.group.type, limit.type, limit.value)
```

The entries come from the Rate Limits API, an Admin API feature, through the Anthropic SDK method `client.organization.rate_limits.list()`.